Kofi is a bench technician who does all his checking in Excel. He needs to sort today's plate results before a meeting, and nested files are no use to him. His manager still wants a structured copy for the data lake.

The instrument-data-to-allotrope skill, in the bio-research plugin of Anthropic's anthropics/knowledge-work-plugins repository, offers a flattened CSV output. This is a 2D table in which each measurement becomes one row, with the metadata repeated. The skill lists it as best for quick analysis, Excel users and systems without JSON support.

The default output is different: Allotrope Simple Model (ASM) JSON, a full semantic structure. Kofi and his manager do not have to settle on one, because the skill can generate both formats, an option it describes as giving maximum flexibility. Kofi opens the CSV, and the ASM JSON goes to the data lake.